The research summary waypoint of Anthropic's clinical-trial-protocol skill, `waypoints/01_clinical_research_summary.json`, is selective about what it stores. It keeps structured summaries of the top 5-10 similar trials, the key FDA regulatory pathway information gathered in the regulatory research, and the design and endpoint recommendations. Full trial details beyond the summary are discarded. The skill belongs to the healthcare plugin in the anthropics/healthcare GitHub repository.